Tiers 1 and 2 of the access ladder in Anthropic's Claude for Manufacturing plugin both use an MCP server that someone else has already written. Tier 1 is a vendor-native or hosted MCP: it is real-time, costs nothing to build beyond setup, and is maintained by the vendor. Its catch is that you inherit the vendor's scope exactly, including its limits. Tier 2 is a community or third-party MCP, also real-time, with a low cost to evaluate and wire. Nobody maintains it unless you fork it, and you own it the moment it breaks.